**Preparing the summary before it is needed**

A furniture retailer's support bot, built by Tomasz on the Claude API, handles long troubleshooting chats. His home-made fix does nothing until the conversation fills the context, and only then does it stop and summarize. Customers hit an abrupt break in the middle of describing a wobbly table leg.

Tomasz has built a reactive approach, one that waits until the context is full. The Claude Cookbook recipe "Session memory compaction" (January 2026) teaches the proactive alternative, meant to avoid those jarring context-limit interruptions. The application builds session memory, a compressed summary of the conversation, in the background while the chat goes on. When compaction is needed, meaning the long history must be condensed to stay within the limit, the memory already exists, so compaction is instant. The recipe demonstrates the pattern in Python with the Anthropic SDK.